Halfway through a long debugging conversation at the root of a monorepo, Dmitri remembers that the billing team keeps handy skills, commands and subagents under `packages/billing`. He would like to use them now without quitting and losing his place.

The `/add-dir` command in Claude Code handles this. Run during the session with the path of a subdirectory of the primary working directory, which by default is the directory where Claude Code was started, it loads that subdirectory's skills, commands and subagents:

```text
/add-dir packages/billing
```

They stay available for the remainder of the session. Claude Code does not add a working directory in this case; the effect is the loading of those three configuration types. Dmitri needs Claude Code v2.1.257 or later for this behaviour.